**Q: Odd network here: our company uses public IPv4 ranges internally, and our cloud gateway lives on one of them. How do we let Claude Code's `/login` reach it?**

Claude Code has a setting for that layout, `gatewayInternalNetworks`. It lets `/login` reach a cloud gateway on public IPv4 space that your organization uses internally.

The key is managed-only, so it has to go in the managed settings your organization deploys. An individual developer can't add it through `~/.claude/settings.json`, `.claude/settings.json` or `.claude/settings.local.json`. The address that the login screen connects to is set by a separate key, `forceLoginGatewayUrl`, which goes in user or managed settings.